**Q: One of our services emits tool definitions in a different sequence and spells out fields the other leaves at their defaults. Does bouncing between them invalidate thinking blocks?**

Neither difference counts. Preserved thinking on the Claude API (Claude Opus 5.5+, Sonnet 5.5+, Haiku 5.5, Fable 5.1/5.2, Mythos 5.1/5.2) records the `tools` in each thinking block's signature and compares them as a set keyed by tool name, so position in the array is irrelevant. A tool field left at its default is not a difference either. Real changes to a tool still register: if one service renders today's date into the description of `lookup_order`, the check sees an edit, and `prefix_diff.py`, the request-diffing script, reports it.